**Q: New Claude Tag admin here. Do I need to allowlist PyPI and npm before Claude can install packages in a Slack channel?**

No. A newly created Claude Tag environment, which is the sandboxed compute configuration a channel's sessions run in, starts at the network access level called **Limited access**. That level permits a documented set of package registries and developer hosts. Hosts such as `pypi.org` and `registry.npmjs.org` are reachable from the channel already, so you don't have to create a domain entry (the per-host allow rule admins add) for either of them. **Limited access** covers only that documented set, so other hosts need to be allowed separately.